**`spring.ai.mcp.client.toolcallback.enabled`**

`spring.ai.mcp.client.toolcallback.enabled` is a Spring AI property for Java applications acting as Model Context Protocol (MCP) clients. Set to `true`, it enables the tool callback mechanism, which automatically registers all MCP tools as Spring AI tools. The mechanism is enabled by default. The Brave Search chatbot example still states the setting explicitly in its `application.yml`:

```yml
spring:
  ai:
    mcp:
      client:
        toolcallback:
          enabled: true
```